A technical writer asks Claude Code to produce a very long configuration file, and for a while the terminal shows no progress. He nearly cancels, assuming it has frozen.

What he saw fits tool inputs not streaming: without streaming, long file writes can look stuck. The environment variable `CLAUDE_CODE_ENABLE_FINE_GRAINED_TOOL_STREAMING` governs whether tool inputs stream as Claude generates them. On the Anthropic API, streaming is on by default from Claude Code v2.1.361, and it is also on by default for some models on Amazon Bedrock and Google Cloud's Agent Platform. It is off by default when an `ANTHROPIC_*BASE_URL` variable points at a gateway or proxy.

He connects directly to the Anthropic API on an older release, so updating to v2.1.361 or later gives him the default. Anyone who prefers to opt out sets the variable to `0`:

```bash
export CLAUDE_CODE_ENABLE_FINE_GRAINED_TOOL_STREAMING=0
```